A bakery owner, Khalid Kapoor, has never set up a search ad. He wants his shop to appear when people look for birthday cakes, and he also wants a Facebook campaign that gets customers to message him about orders.

Both jobs match uses named in the listing for Windsor.ai for Paid Media, a plugin in the Claude marketplace. According to that listing, people use it to build Google Ads Search campaigns, working from keywords through to ads and sitelinks. The listing also says people use it to launch Meta Ads campaigns with one of four aims: sales, leads, traffic or messages. Khalid's search campaign falls under the first use, and his Facebook campaign for order inquiries falls under the messages aim of the second.